The Safety Notice file, in Enterprise Frontier Safeguards (beta), carries a message from Anthropic in seven fields: `schema_version`, `id`, `case_ids`, `kind`, `created_at`, `message`, and `respond_by`. The `id` starts with `rvn_` and names the file. `case_ids` lists the Safety Cases concerned, and an empty list means your organization as a whole. `kind.type` is `response_requested`, `warning`, or `question`. `message` runs up to 2,000 characters and never quotes a Transcript, the readable copy of a flagged message.